**Decision Guide: Does the ICD-10-CM Coding Skill Fit Your Work?**

The ICD-10-CM Coding Skill (`skills/icd10-cm`) belongs to the Claude for Healthcare plugin in the anthropics/healthcare GitHub repository. It pulls billable ICD-10-CM diagnosis codes out of clinical notes, working as a professional coder does when assembling a claim. Four questions settle whether it suits a given job.

**What kind of encounter is it?** Outpatient encounter coding is what the skill was written for and validated on: primary care, ambulatory follow-ups and minor injury visits. Two areas are not specifically covered. One is inpatient-specific conventions, such as POA indicators and DRG considerations. The other is specialty regimes with heavy 7th-character logic, such as poisonings/adverse effects and obstetrics.

**What kind of code do you need?** This skill produces diagnosis codes. According to its README, further code-system skills for procedure coding and drug/supply coding, along with a coding-audit workflow, slot in alongside it in the plugin as they are built.

**Who will review the result?** Certified coder review is still required, because the skill only assists a coding workflow. The billing provider keeps final responsibility for the claim.

**Where will it run?** The whole plugin, whose bundled ICD-10 Codes connector supplies the skill's lookup tools out of the box, is experimental and offered as-is for evaluation against test/sandbox systems. It has not been validated for clinical use and is not a medical device. Patient-care or coverage decisions should not be driven by it without qualified human review.